# Test plan: five cases for your Claude async tool loop

Async tools let a Claude Messages API application answer a slow tool call with a *running result* and deliver the final outcome afterward. The SDK's tool runner doesn't support them, so the loop is your own code and deserves tests. The expected behavior below matches Anthropic's Python tutorial program, which uses `claude-opus-5-6`, a slow tool `run_tests`, a quick tool `list_packages`, and the `wait` tool. Feed each case in as a stubbed response.

**Case 1: a slow call, then a quick call.** Expect `run_tests` to start its work and get an immediate `tool_result` with `"status": "running"`. A later `list_packages` call should get its final result immediately, although the tests haven't finished.

**Case 2: `wait` beside `list_packages`.** Expect no pause. Both calls are answered right away, because holding the wait call open would delay the first result of `list_packages`.

**Case 3: a tool name that nobody declared.** Expect a failed result, so the call isn't left without an answer:

```python
{
    "type": "tool_result",
    "tool_use_id": call.id,
    "content": f"Unknown tool: {call.name}",
    "status": "failed",
}
```

**Case 4: an empty response while tests run.** Expect no new `assistant` entry in `messages`, and expect the loop to keep going. The next results should merge into the previous `user` message of results.

**Case 5: `stop_reason` is `max_tokens`.** Any value other than `tool_use` or `end_turn` should end the loop and keep that response out of `messages`. When the cleanup step then ends the running calls, its results should merge into the existing `user` results message, as in case 4. An error that stops the loop before a response is stored leads to the same merge.